`auth-regression-pack`, one of the skills in the Claude marketplace plugin Proxy Mail QA, runs a repeatable check of an app's sign-up, password reset and invitation emails and the links in them. Link reuse and replaced links are part of the check. The run ends in a report that says what changed.